A family-history agent on the Claude API rarely traces test lineages beyond two generations, and the team is ready to conclude that the model cannot handle the research. The agent, however, is capped at six steps and has no tool for searching parish records.

From outside, limits in the scaffold (the tools, budgets, retry logic and templates around the model) look just like capability gaps. A missing tool, a tight step budget, a retry policy that gives up early, or a template that drops context can each depress an eval score.

To attribute the result to the right layer, change one side while holding the other fixed, where practical. The team can keep the model and raise the step cap or add the records tool. Alternatively, it can keep the scaffold unchanged and swap the model, then see which change moves the score.